Whenever a teacher clicks an old lesson-planning chat in Tomás's app, she only wants to reread what was said. Tomás built the app on the Python Claude Agent SDK, and his first idea was to start the agent up again on each click just to get the text onto the screen.

Starting the agent is unnecessary for display. The SDK saves each conversation, called a session, as a JSONL transcript on disk, and its session management functions can read a stored session's messages back into an app's UI without spawning the agent. The function for this job is `get_session_messages()`, which reconstructs the message chain from the transcript and returns the user and assistant turns in order.

Tomás calls it when a row in the sidebar is clicked and renders the turns in the main view. He needs `claude-agent-sdk` v0.1.51 or later, the version in which these functions landed.